The folders `skills/`, `commands/`, `agents/`, `hooks/`, `monitors/` and `.claude-plugin/` organize a Claude for Government plugin package. Their names are lowercase and case-sensitive. `commands/` and `agents/` take `.md` files, while `hooks/` and `monitors/` take `.json` files. `skills/` accepts `.md`, `.txt`, `.json`, `.yaml`, `.yml` and `.csv`. `.claude-plugin/` holds the manifest and an optional `icon.png`. Files such as `README.md`, `LICENSE` and `CONNECTORS.md` can sit at the root, and other text files in the listed formats are accepted at the root or in folders of your own.